A name like `quarterly_sales.csv` tells an agent far more than `tmp1.csv` does, so descriptive names are recommended for files uploaded to Claude Managed Agents (beta). That advice comes paired with the fact that choosing a location for a mounted file is not required: the `mount_path` field of a file resource is optional. Java and PHP spell the field `mountPath`, while C# and Go spell it `MountPath`.